In receive mode, the `/ip-legal:cease-desist` skill of the ip-legal plugin (Anthropic's claude-for-legal repository) stops short of drafting for two outcomes: pre-empting the sender of a cease-and-desist letter, and filing to cancel. For either one, the skill tells Claude not to draft and to escalate to outside counsel, following the IP litigation row of the practice profile. The practice profile is the configuration file at `~/.claude/plugins/config/claude-for-legal/ip-legal/CLAUDE.md`, written by the plugin's cold-start interview.